The Kubernetes guide in the Claude Agent SDK hosting cookbook is written for teams that need the agent on their own Kubernetes cluster. It names three such situations: regulated environments, an existing platform, and custom networking. Before the self-hosting instructions begin, the guide also says who it is not meant for: anyone who just wants a hosted agent without running infrastructure is advised to use Anthropic's managed option.